**Design note: tracking MCP servers with Claude Compliance API integrations**

*Goal.* A security team on Claude Enterprise wants to know which MCP (Model Context Protocol) servers are connected to Claude and how they are used. The Claude Compliance API feeds Claude activity to third-party security platforms, and five of them treat MCP in different ways.

*Inventory.* Salt Security maintains a continuous, authoritative list of every MCP server connected to Claude Enterprise, tracking which servers were added, which were removed, and which are active. It works through a single read-only scope that never touches prompts or conversation content. Snyk builds a wider catalog: a complete inventory of the Claude Enterprise environment that covers models, approved MCP servers, and tool-level permissions, shown in the platform that teams already use to govern the rest of their stack.

*Detection.* Reco ingests activity logs and conversation data to monitor Claude Enterprise for AI security threats, posture risks, and identity anomalies. MCP server abuse is one of its detections, next to permission escalations and unauthorized access, and violations are mapped to frameworks such as MITRE ATT&CK and OWASP LLM Top 10. Silverfort approaches the subject through identity. Its unified identity graph of Claude identities and activity surfaces ungoverned MCP servers and exposed tunnel secrets, along with SSO bypass, public artifacts, dormant privileged users, and incomplete offboarding.

*Enforcement.* Pluto Security enforces policies on MCPs, connectors, tool usage, and agent actions, with real-time visibility across Claude Code, Cowork, and Office Agents. It also identifies malicious ecosystem components and detects risks such as prompt injection and sensitive-data exposure.

*Trade-off.* Salt Security stays away from conversation content, whereas Reco reads conversation data as part of its monitoring.